`default_inference_geo` sits under `data_residency` in the `anthropic_workspace` resource of the Anthropic Terraform provider. It is a String giving the inference geo applied when requests omit that parameter. The available values are "global" and "us", and 'global' is used if the setting is omitted. The chosen value must be a member of `allowed_inference_geos`, the workspace's list of permitted geos, unless that list is `"unrestricted"`. Removing the setting from the configuration keeps the current value.

```terraform
default_inference_geo = "global"
```